Content blocks in a Claude Haiku 5.5 response should be selected by their `type` field rather than by where they sit in the list. Adaptive thinking, in which the model determines when and how much to think, is active by default, even for a request that says nothing about thinking. As a result, one or more `thinking` blocks can come ahead of the answer. Client code ported from Claude Haiku 4.5 that treats block number one as the reply needs this update.